**Q: Is it true that exam scores in a Syracuse course rose 12 points once students practiced with Claude grading their typed answers?**

That's correct, as Anthropic's case study reports it. Jeff Rubin, Syracuse University's Chief Digital Officer, redesigned the practice assessment for his course after a multiple-choice version did little. The new version works like a flash card: a student receives a term and types in an answer. Claude then grades the response and identifies where it could be stronger, based on actual words Rubin has used in class.

Exam scores jumped 12 points, which gave Rubin the highest first-exam results in his 15+ years of teaching the course. He credited the change in approach: "It wasn't the tool. It was how I was using it."